**Belvo MCP in Brazil and in Mexico: a comparison**

The Belvo MCP connector lets Claude work with a person's own financial information, and it is available for data from two countries. What can be linked differs between them.

| | Brazil | Mexico |
|---|---|---|
| Data the connector is available for | Bank accounts and INSS records | SAT records and IMSS records |
| Record type with its own tool prefix | INSS (`inss_`) | IMSS (`imss_`) |
| Tools with that prefix | `inss_list_employments`, `inss_list_owners` | `imss_list_current_employments`, `imss_list_employment_records` |

INSS and IMSS differ by a single letter and are easy to confuse. INSS records belong to the Brazilian side of the connector, and IMSS records belong to the Mexican side. Each type has exactly two tools, but the pairs are not mirror images. Both IMSS tool names refer to employment, one to current employments and the other to employment records. Of the INSS pair, one name refers to employments and the other to owners.

The setup that Belvo's marketplace listing describes is not split by country. A user adds Belvo as a connector in Claude and then links a first data source, a process that Belvo says takes minutes. Someone in Brazil might begin with a bank account, and someone in Mexico might begin with SAT records. In either case the listing leaves the choice of what to connect with the user, who can disconnect anytime.